**Beginner here. I saved the `id` from my first response and pass it as `previous_message_id` on every turn. Turn two works and turn three fails. Why?**

That `id` isn't a permanent handle for the thread. In message threads on the Claude API (beta header `message-threads-2026-08-12`), a response `id` can be continued only once. Turn two used it, so turn three gets a 400 error with the code `thread_already_continued`. Overwrite your saved value after each response, and always continue from the newest one:

```json
"thread": {"type": "continue", "previous_message_id": "<latest response id>"}
```

If your client never received the response that continued the old `id`, you have no newer value to use. In that case, replay: send the full conversation in a new create request.